Most flagged items are false alarms. That is how Anthropic's guide "The AI investment firm" characterizes the output of the surveillance systems that investment firms run, which mark any trade or message that might violate a rule. A flag therefore signals a possible breach, and in the majority of cases it does not turn out to be a real one.